**One list for both Macs and PCs**

A university lab runs a mix of Macs and Windows machines, and Ingrid maintains two differently formatted copies of the same model list for Claude Desktop on third-party (3P). The copies keep drifting apart.

She can keep one. For an array- or object-typed key such as `inferenceModels`, the portable encoding is a JSON string, which works on every platform. In a macOS `.mobileconfig` profile, the value is a single `<string>` element containing `[...]` or `{...}`:

```xml
<string>["claude-sonnet-5","claude-opus-5"]</string>
```

On Windows, the same JSON text goes into a `REG_SZ` registry value:

```
["claude-sonnet-5","claude-opus-5"]
```

Her existing Mac profiles aren't wrong if they use native structures. A macOS profile may carry the value as an `<array>` or `<dict>`, and the app reads it as the equivalent JSON. The string form is the one she can paste into both places.